**Forum answer: "Can my TypeScript self-hosted worker start only when a session runs?"**

> We run a Claude Managed Agents environment of type `self_hosted`, so tools execute on our machines. Sessions are rare, and a permanent polling process seems wasteful. The example I found is in Python. What does TypeScript look like?

It can. Register a webhook for `session.status_run_started` and let that delivery wake the worker in place of an always-on loop. The TypeScript SDK follows the Python structure, with options passed as camelCase objects.

Begin by verifying what arrived:

```typescript
client.beta.webhooks.unwrap(body, { headers })
```

If the event is the one you registered for, acknowledge the delivery and start the queue work as a detached promise. That background work relies on two helpers, both under `client.beta.environments.work`. The first yields claimed work items:

```typescript
client.beta.environments.work.poller({
  environmentId, environmentKey,
  blockMs: null, reclaimOlderThanMs: 2000, drain: true, autoStop: false,
})
```

The second, `worker({workdir})`, returns the worker that services one item at a time. For each yielded `work`, call:

```typescript
client.beta.environments.work.worker({ workdir }).handleItem({
  workId, environmentId, sessionId, environmentKey,
  workSecret: work.secret,
})
```

Here `workId` is the item's `work.id` and `sessionId` is `work.data.id`. Where the Python example shows `worker(workdir="/workspace")` and `handle_item`, these are the equivalents.

Two cautions apply. Don't `await` the drain before responding, since the session run lasts longer than the webhook delivery timeout, and keep the Node.js process running until the promise settles. Also pass `workSecret` on every call, because sessions with memory stores fail at claim time without it.